**The agent object returned by Create Agent on Amazon Bedrock**

Create Agent (`POST /anthropic/v1/agents`) in the Claude Managed Agents beta on Amazon Bedrock returns an agent object. Its `type` is `"agent"`, and its `id` is a unique identifier that starts with `agent_`. `archived_at` is null if the agent is not archived. `description` and `system` (the system prompt) are null until set. `created_at` records when version 1 was created and is the same on every version.